"Every 503 means try later" is the rule in a news-digest app's HTTP wrapper, and the wrapper also handles renewing each publisher's Claude credentials. That rule is too broad for a token refresh in Linked billing, part of the Claude Platform OAuth beta.

Two responses from `auth.claude.com` confirm that nothing was revoked. One is a `429`. The other is a `503` refusal, which has both a `retry-after` header and `"type": "error"` at the top level of the body. For either, the app waits at least as long as `retry-after` says and then sends the same refresh token again. A `429` without that header calls for backing off first.

A `503` missing either mark is treated like any other `5xx`: the refresh might have worked. Waiting is then the wrong move, and the app sends the request once more, right away.